**Apify and its Actors in the Claude marketplace**

Apify appears as a plugin in the Claude marketplace on claude.com, where an "Add to Claude" link lets a user add it. The listing sums up the plugin in one line: "Extract data from any website with thousands of tools."

The listing describes Apify as the world's largest marketplace of tools for four kinds of work: web scraping, crawling, data extraction and web automation. That ranking is the listing's own claim. Two marketplaces are therefore involved. The Claude marketplace is where the plugin is found, and Apify is itself a marketplace of web data tools.

Apify calls these tools Actors. According to the listing, Actors can be used to extract structured data from social media, e-commerce, search engines, maps, travel sites or any other website. The five named categories are followed by "any other website," so the list is open-ended.

The word "tool" has a second meaning here, because the plugin also comes with its own list of named tools. Four of them concern finding Actors and getting their details:

- `search-actors`
- `search-actors-widget`
- `fetch-actor-details`
- `fetch-actor-details-widget`

These four form two pairs. Each pair has a base name and a second name that adds the suffix `-widget`. One pair begins with the verb "search" and the other with the verb "fetch."